**Q: Object-level audit trail for the S3 bucket Anthropic writes to. Free by default?**

No. For Enterprise Frontier Safeguards (beta) with customer-owned storage on Amazon S3, what you get with no setup is CloudTrail **Event history**, which shows each time Anthropic assumes one of your IAM roles. It leaves out reads, writes, and deletes of objects, because those are Amazon S3 data events. If you want CloudTrail to record them, turn on data event logging for the bucket yourself. AWS charges for that logging, so account for the cost before you enable it.